**I assumed my shell exports always beat Claude Code's settings files. My profile exports `CLAUDE_CODE_USE_VERTEX` and I want it off without editing the profile. Possible?**

The precedence runs the other way: a value in Claude Code's `env` setting overwrites the same variable exported by your shell. To cancel a provider variable like this one, give it an empty string:

```json
{
  "env": {
    "CLAUDE_CODE_USE_VERTEX": ""
  }
}
```

If more than one settings file defines the variable, the file with the highest precedence supplies the value. The exceptions are variables that Claude Code ignores in `env`, such as those project and local settings aren't allowed to set.